**A bad secret saves fine and fails later**

A mistyped secret can be saved successfully and only cause trouble once an agent is running. The session then emits an authentication or downstream error and keeps going. This is how vaults, the credential store of Claude Managed Agents (beta), handle credentials: nothing is checked at storage time, and validation waits for session runtime. Successful creation is therefore no proof that a credential works.